**Q: I'm new to Zoom integrations and keep seeing strings like `phone:read:voicemail:admin`. How are these built, and is there a lookup list in Anthropic's plugins repo?**

Those strings are granular OAuth scopes, and there is a list. The Zoom plugin, a partner-built Claude plugin in Anthropic's knowledge-work-plugins GitHub repository, ships a reference file in its OAuth skill, `granular-scopes.md`, that maps Zoom API endpoints to the scopes they accept. Each scope reads as product:action:resource, and it can carry an optional `:admin` or `:master` suffix. A single Zoom Phone permission can therefore appear in three forms:

```
phone:read:voicemail
phone:read:voicemail:admin
phone:read:voicemail:master
```

Here `phone` is the product, `read` is the action and `voicemail` is the resource. The full path is `partner-built/zoom-plugin/skills/oauth/references/granular-scopes.md`.